A bookkeeping service offers two plans. On the higher one, its Claude Managed Agents assistant keeps answering while bank imports run. On the basic one, it waits. Basic-plan sessions fail to start with a 400 error, and the request log shows `"async_tools": null`.

The `async_tools` field controls whether the agent can keep working while tool calls run. `null` isn't a way to say "off": the API returns a 400 for it. Omitting the field is what works, and it means `{"type": "disabled"}`.

In Python, add the field only when the plan calls for it:

```python
extra = {"async_tools": {"type": "enabled"}} if higher_plan else {}

session = client.beta.sessions.create(
    agent=AGENT_ID,
    environment_id=ENVIRONMENT_ID,
    **extra,
)
```

The choice is fixed at creation, so a customer who upgrades gets the new behavior in new sessions only.